**Debugging a colleague's hill-climb on our Claude app: big gains on train, nothing on test. What should I check first?**

Look at how the train slice was chosen. A healthy gain on train (the cases whose transcripts the analyzer reads to propose changes) alongside a flat test set (the held-out cases) is the signature of a train slice selected for low baseline scores. Two effects produce it. The analyzer only ever saw pathological cases, so its changes were tuned for the tail. And cases picked for scoring badly regress toward the mean when re-run anyway, so the train score tends to rise with or without the edits. A sound split is drawn at random, stratified by `tags[0]`, with train made large enough to hold the failures it needs.